**Name and role, but no personal data**

When a participant has a Zoom identity yet has not authorized a Zoom App, the app learns only a little about them. A call to the Zoom Apps SDK yields a name and a role, with personal data left out:

```javascript
const user = await zoomSdk.getUserContext();
```

API access at this point amounts to read-only context. In the guest mode example of the Zoom plugin, published in Anthropic's `knowledge-work-plugins` repository, this level of access belongs to the state named Authenticated.